Four cards sit on the sprint board at a wedding-planning marketplace. Let Claude in Slack call the vendor directory, which takes a password. Swap keys from the secrets manager. Show the team lead which keys Claude has been given. Cut Claude off from a retired invoicing tool.

All four map to credentials in a Claude Tag Bundle, managed through the Claude Tag API (beta, Claude Enterprise organizations only). A Bundle holds credentials for outside services so that Claude can work with them from Slack. Bundle credentials fit when you:

- want Claude to call a service that takes an API key, a password or a private key
- rotate secrets from a pipeline or a secrets manager
- must audit which credentials a Bundle holds
- need Claude to stop using a credential